**Q: Fresh empty `data/`, connect token stored, no backup. Where do the certificates come from now? Our Claude Enterprise MCP tunnel runs on Docker Compose, and I'm not sure if I copy something or run setup.**

That depends on your certificate option and on which host you're repairing:

- **A certificate authority (CA) that setup created, first host:** run setup with a new token.
- **Your own CA, first host:** copy the CA in with the command from the certificate setup steps.
- **Your own server certificate, any host:** copy it in with the copy command from those same steps.
- **An added host:** copy the certificate from the first host, unless you use your own server certificate.

Setup never belongs on an added host, where it can add a second CA to the tunnel and replace that host's certificate. After setup passes or the copy finishes, both containers need to be created again.